MCP resource lists in Claude Code appear in two places: the resource list tool and @-mention suggestions. Claude Code 2.1.281 changed both so that they skip MCP Apps UI resources. Those resources are left out of the listings only and have not become unreachable, because reading one by its URI still works after the change.